Hannah edits a company newsletter. Her tasks and projects showed up after the move from a cloud provider to Claude Enterprise, but her standing style guidance and one skill didn't, and she is about to retype them.

Claude Desktop has a place to finish this work: **Settings > Privacy > Import**. There she clicks:

- **Add instructions**, once for each set of instructions listed.
- **Add to memory**, repeating until **Notes from Cowork** disappears. Memory must be turned on for this.
- **Import…**, if a skill is missing from **Plugins** or **Customize > Skills**, whichever her sidebar shows.

One gap needs manual work. Claude may leave out notes about how it should respond, so Hannah adds those to her instructions herself. She avoids the **Remove** button on that screen, which deletes migrated chats, sessions, and projects.